An operator has set aside several Kubernetes nodes for self-hosted Claude Managed Agents sandboxes under the standard `runc` runtime and needs sandbox pods to land on them. Two matching pieces do this. In the `runc` RuntimeClass (the object that chooses the runtime and nodes for sandbox pods), `scheduling.nodeSelector` holds this entry:

```yaml
  nodeSelector:
    cma.anthropic.com/sandbox-node: "true"
```

On the node side, each of the reserved machines carries the label that the entry selects, `cma.anthropic.com/sandbox-node=true`.